Capability negotiation in the Model Context Protocol (MCP) means that participants declare what they support, and the protocol adapts rather than assumes. It is what makes the design principle "interoperability over optimization" concrete. That principle favors features that degrade gracefully, because MCP runs across clients, servers and models of widely varying sophistication.